**`multiagent.coordinator.agents.agent`**

`agent` is the block in `multiagent.coordinator.agents` that points a coordinator at another agent, on the `anthropic_beta_agent` resource of the Anthropic Terraform provider. It takes `id`, the agent ID, and an optional number, `version`, which selects a specific agent version and must be at least 1 if specified. Setting `version` to the referenced agent's own `version` attribute makes the entry follow new versions.

```terraform
multiagent = {
  coordinator = {
    agents = [{
      agent = {
        id      = anthropic_beta_agent.worker.id
        version = anthropic_beta_agent.worker.version
      }
    }]
  }
}
```